**Case study: a budgeting assistant that remembers its ledger file**

A personal budgeting app uses the Claude API's code execution tool through the Python SDK. In the first session, Claude writes a ledger to `/tmp/ledger.csv` in its container, the sandbox where commands run. Later sessions need that file, so the app passes the earlier container ID along:

```python
import anthropic

client = anthropic.Anthropic()
tools = [{"type": "code_execution_20250825", "name": "code_execution"}]

first = client.messages.create(
    model="claude-opus-5-6",
    max_tokens=4096,
    messages=[{"role": "user", "content": "Save rent 900 and food 320 to '/tmp/ledger.csv'"}],
    tools=tools,
)

later = client.messages.create(
    container=first.container.id,
    model="claude-opus-5-6",
    max_tokens=4096,
    messages=[{"role": "user", "content": "Total the amounts in '/tmp/ledger.csv'"}],
    tools=tools,
)
```

The `container` argument is what keeps the ledger reachable across requests. The team handles three situations around it.

*A turn is paused.* A stop reason of `pause_turn` means the API paused a long-running turn. The app sends the response back unchanged in a follow-up request so Claude can continue, and it includes that response's container ID. Omitting the ID would start a new container and lose the files written earlier in the turn.

*A user returns after six weeks.* Containers expire 30 days after creation. A request naming an expired one gets an error, not a restored sandbox. The app repeats the request with no `container` parameter, receives a new container, and rebuilds the ledger.

*A command fails.* For each `bash_code_execution_result`, the app looks at `return_code`. With 0 it shows `stdout`, the output of a successful run. With a non-zero value it logs `stderr`, which holds the error messages.